`ahrefs-content-gap` is a read-only Agent Skill in Ahrefs Skills - Automations.app, a plugin listed in the Claude marketplace. It prioritizes Ahrefs Content Gap opportunities. Three criteria set the priority: competitor relevance, SERP evidence (SERP stands for search engine results page), and business fit.